"DRI-ing Your Career," a webinar listed on claude.com for October 13, 2026, takes its name from the abbreviation DRI, meaning Directly Responsible Individual. The session is about filling that role for one's own career. Its description names three themes: the power a person actually has to shape a career, how to build oneself when no one is offering to, and getting coachable enough to grow from the hard moments. The views expressed are the speakers' own, not Anthropic's.